**Decision guide: which measuring tool `modernize-assess` uses**

The `/code-modernization:modernize-assess` command in Anthropic's code-modernization plugin for Claude Code measures legacy code with `scc`, `cloc` or plain shell commands, depending on what is installed. The order of preference differs between its two modes.

**Inventorying one system (Single-system mode)**

- If `scc` is present, Claude uses it for the inventory and the list of most complex files.
- If `scc` is missing, Claude uses `cloc` and computes the COCOMO index by hand.
- If `cloc` is missing too, Claude counts with `find` + `wc -l` by extension and ranks complexity by decision keywords: `IF`/`EVALUATE`/`PERFORM` for COBOL, and `if`/`for`/`while`/`case`/`catch` for C-family languages.
- Whichever path applies, Claude states which tool it used.

**Sweeping many systems (Portfolio mode)**

- For source lines of code and dominant language, `cloc --csv` comes first, then `scc`, then `find` + `wc -l`.
- For complexity, every system is measured the same way: `scc`'s per-file complexity is summed and divided by KSLOC (thousands of source lines), and the most complex single file is recorded. Without `scc`, decision keywords are counted identically everywhere.
- The row also holds the file count, dependency freshness (age or pinned-version count of the manifest) and documentation coverage. A source file counts toward coverage when its opening comment describes the file and is not just a license; the presence of architecture docs is also checked.

**In either mode**

The COCOMO index is `2.94 × KSLOC^1.10`. It assumes human-team productivity, so the command uses it only as a relative size measure, for example to rank systems, and never as a timeline or a cost. For the portfolio report, Claude is told to label the column "index" and to print no person-months, date or duration.